Deploy on AWS, a plugin in the Claude marketplace, defaults to a minimal setup with dev-sized configurations. A user with a production workload changes this by specifying "production-ready". The plugin then provides multi-AZ (multiple Availability Zone), redundant configurations in place of the default. Without that phrase, the dev-sized configuration is what the plugin uses.